**My Claude Fable 5.2 agent quits halfway through long jobs. Is something broken?**

Probably not. On long tasks with many steps, Claude Fable 5.2 sometimes closes its turn while work remains. Three endings are typical: it writes out a list of the remaining steps, it offers to continue if you want, or it halts at an everyday obstacle such as a timeout.

Look at your effort setting, which controls how much the model thinks and how many tool calls it makes. These premature stops are more frequent at `low` and `medium` than at higher levels. If your agent shows the pattern, add system prompt text telling the model to persist until the requested work is finished.